Writing his first config to let Claude reach a newsroom's archive server, Lars wants to know which lines he must fill in and which he can skip.

He is configuring the MCP Gateway for MCP Tunnels, a private beta that connects Claude to MCP servers on a private network. Four fields are required: `listen_addr`, `tls.cert_file`, `tls.key_file` and `routes`, which maps a hostname or prefix to an upstream URL. Among the optional ones, `log_level` (`debug`, `info`, `warn`, `error`) defaults to `info`, and `shutdown_timeout`, the wait for in-flight requests during graceful shutdown, defaults to `30s`. `tunnel_domain`, the base domain for prefix route resolution, has no default. Lars sets it so his route keys act as subdomain prefixes in `config/mcp-gateway.yaml` (Docker Compose):

```yaml
listen_addr: ":8080"
tunnel_domain: abcd1234.tunnel.anthropic.com
tls:
  cert_file: /data/tls.crt
  key_file: /data/tls.key
routes:
  docs: http://docs-mcp.internal:8080
```